**What the Anthropic Rust SDK uses when nothing else is configured**

Consider an environment with no `ANTHROPIC_API_KEY`, no `ANTHROPIC_AUTH_TOKEN`, no `ANTHROPIC_PROFILE` and no complete set of workload identity variables, and a builder with no credential or authentication header of its own. The Anthropic Rust SDK's `build` method still has one candidate left. Its last fallback is the active profile, found in the SDK at `credentials::profiles::ConfigDir::active_profile`. No step follows it. A named profile that exists in `ANTHROPIC_PROFILE` but cannot be used is a different case, because `build` then returns `ConfigError::Credentials`.